Reading back what was said in an earlier session of the Claude Agent SDK for TypeScript means loading the conversation history from that session's transcript file. A long history can be fetched in pages with the `limit` and `offset` options. The function that does this is `getSessionMessages()`, which first shipped in version 0.2.59. Its memory usage on large sessions whose history had been compacted was improved in version 0.2.69.